Waiting until a participant's video is actually on avoids a common subscription failure in Zoom Video SDK apps for Windows. The troubleshooting guide in the Zoom plugin for Claude does this by checking `getVideoStatus().isOn` inside `onUserVideoStatusChanged` instead of subscribing in `onUserJoin`:

```cpp
void onUserVideoStatusChanged(..., userList) override {
    for (auto user : userList) {
        if (user->GetVideoPipe()->getVideoStatus().isOn) {
            user->GetVideoCanvas()->subscribeWithView(hwnd, ...);
        }
    }
}
```

Subscribing before the video is ready is the cause the guide gives for `subscribeWithView` returning error 2.